Teachers using a lesson-prep service keep asking for slides, grade sheets, worksheets and printable handouts, and the developer is about to write generation instructions for each file format by hand. Anthropic already provides pre-built Agent Skills, ready-made packages of instructions for common document tasks. On the Claude API each one is referenced by a short `skill_id`:

| Format | `skill_id` |
| --- | --- |
| PowerPoint | `pptx` |
| Excel | `xlsx` |
| Word | `docx` |
| PDF | `pdf` |

The developer lists the wanted Skills, each with its `type` and `skill_id`, in `container.skills` of the Messages API request and includes the code execution tool, whose container the Skills run in. With `pptx` and `docx` listed, a supported model such as `claude-haiku-5-5` uses whichever is relevant to the teacher's request. These four Skills are also on claude.ai but are not available in Claude Code.